Token counts mean little to the owner of a used-book marketplace, who asks the developer what the Claude-written listing blurbs cost in actual money last month.

The dollar profile comes from the cost endpoint of the Usage and Cost Analytics API. It takes `group_by[]` several times in one request, and it should cover the same range as the token read from `GET /v1/organizations/analytics/usage`:

```
GET /v1/organizations/analytics/cost?group_by[]=model&group_by[]=cost_type&group_by[]=token_type&starting_at=<UTC midnight>&ending_at=<UTC midnight>
```

Spend is the sum of the `amount` values across the returned rows. Those values are in cents, so a sum of 4,200 means $42. Because the report covers the whole organization, the developer checks that the models and scale match the blurb writer before handing the owner a figure.